**Design note: separate duties for upkeep, Transcripts, and review in EFS storage**

In Enterprise Frontier Safeguards (EFS, in beta) customer-owned storage on Amazon S3, Anthropic works in the customer's bucket through single-purpose IAM roles. Three of them, `maintenance`, `transcripts`, and `review`, carry the same rights on the bucket's KMS key: `kms:GenerateDataKey` and `kms:Decrypt`. Their object permissions are what set them apart.

The `maintenance` role covers several prefixes but has no version removal. Under `slab/`, `media/`, and `slab-manifest/` it reads objects, writes them, and places delete markers. It reads the bucket's configuration and the reports under `inventory/`, lists all four prefixes, and can see unfinished multipart uploads anywhere in the bucket. These permissions, like those of `ingest`, `read`, `media-erasure`, and `verify`, repeat under `safeguards-data/` (for instance `safeguards-data/media/`), and the lifecycle rules and bucket policy apply there as well.

Writing a Transcript does not bring the ability to read it. The `transcripts` role puts Transcripts under `transcripts/`, and may list their versions and delete them permanently, yet reading is outside its permissions.

The `review` role's access varies by prefix:

| Prefix | Content | Access |
| --- | --- | --- |
| `review-cases/` | Safety Cases | Write, read, list, permanently delete |
| `review-summaries/` | Summaries | Write, permanently delete |
| `review-notices/` | Safety Notices | Write, permanently delete |
| `review-responses/` | The customer team's responses | Read and list only |

A response therefore can't be written, changed, or deleted through `review`. This role is also unable to read a Transcript.